**Anthropic's guidance on handling Structured Outputs v2 failures**

Anthropic's Dec 21, 2026 changelog entry on Structured Outputs v2 said that apps need to handle two failure signals for a schema mismatch on Claude Opus 5.6 and Claude Sonnet 5.6. The first is the stop reason `schema_enforcement_failed`, which ends a response that can't match the developer's schema. The second is the 400 error that Amazon Bedrock returned in place of that stop reason at the time of the entry.